Aisha, a site reliability engineer, sees that the certificate her Claude apps gateway presents to the identity provider (IdP) expires next month. She runs three replicas, and her first thought is to overwrite the files in place.

Overwriting alone changes nothing. With certificate client authentication (`private_key_jwt`, Claude Code v2.1.284 or later on the gateway server), the gateway reads the key and certificate once at boot, so a changed file takes effect only after a restart. This order ensures that no token request presents a certificate the IdP doesn't have:

1. Upload the new certificate to the IdP alongside the old one.
2. Replace the key and certificate files that `gateway.yaml` loads, then restart the gateway. A rolling restart works for several replicas, because the IdP holds both certificates.
3. Remove the old certificate from the IdP after every replica has restarted.